A build engineer, Yuki, added Claude Code to a CI job. It runs fine on her laptop, but on the build machine every single request comes back as `403 Forbidden` or `AccessDenied`.

The job uses Claude Platform on AWS, the Anthropic-operated Claude API with IAM access control. When every request fails this way, the likely cause is that the IAM principal Claude Code resolved, meaning the AWS identity it ended up using, lacks permission to invoke the Anthropic service in the workspace.

The place to look is the role attached to the runner that started Claude Code. For a failure on a local machine, it would be the role attached to the AWS profile. That role needs two sets of permissions: the `aws-external-anthropic` actions listed in the IAM action reference, and the AWS STS actions that API calls also require. Yuki should verify both.